**Q: I figured the computer toolset's key action in the Claude Messages API could repeat a press any number of times, say 500 Down presses in one call. Is that allowed?**

No, 500 is over the limit. The input type for that action, `ComputerKeyInput`, presses the key or key combination given in its `text` string. Its optional `repeat` field sets the number of times to repeat the key press, with a minimum of 1 and a maximum of 100. The default is 1, and the field also accepts `null`.

This input presses Down the largest number of times that a single call permits:

```json
{"text": "Down", "repeat": 100}
```

Zero is out of range as well, since the count starts at 1.